**A chess coach's long games end in rejected requests**

A chess coaching app keeps each student's season in a Claude message thread with threshold compaction, which summarizes history at a token trigger (beta headers `message-threads-2026-08-12` and `compact-2026-01-12`). After a refactor, some requests return a 400 error. Two mistakes are worth checking.

The first is a request that contains a `compaction` block but lacks the edit. Every such request needs it, in the form threads accept (`pause_after_compaction` set to `true`, no `instructions`):

```json
"context_management": {
  "edits": [{ "type": "compact_20260112", "pause_after_compaction": true }]
}
```

The second is the model. Claude Opus 4.5, Claude Sonnet 4.5, and Claude Haiku 4.5 don't support threshold compaction, and a thread request with the edit returns a 400 error on them. Choose a supported model such as `claude-opus-5-6`.